**Same-scope credential order in Claude Tag**

Same-scope order refers to which credential Claude uses when two Claude Tag bundles carry credentials for one host at the same level, whether that level is a channel, a workspace, or **Slack** (all connected workspaces and channels). Admins can't configure this order. Across different scopes the rule is fixed, with the narrowest covering credential used, but that rule doesn't settle overlaps inside one scope. Avoid binding overlapping credentials at the same scope: if you can't predict which key acts, a security review can't predict it either.